**How does the Legal plugin for Claude decide how serious a legal risk is?**

Its legal-risk-assessment skill assesses and classifies legal risks with a severity-by-likelihood framework, which weighs how severe a risk is together with how likely it is. The framework comes with escalation criteria. Among the uses that the Legal plugin's marketplace listing suggests for the skill are evaluating contract risk, assessing deal exposure and classifying issues by severity. A classification from this skill is one of the plugin's outputs, and the listing states that all outputs should be reviewed by licensed attorneys.